**One field, two jobs: `content_scan.reason`**

`reason` belongs to the `content_scan` object that the Plugins API on Claude Platform returns for a plugin version, and `status` decides what it means. On a scan that is `completed` with the result `fail`, `reason` gives the main concern the scan found. On a scan whose `status` is `errored`, it says why the scan errored, and the object has no `assessment`. An errored scan's `reason` is never a concern about the files, so read `status` first.

```python
if content_scan["status"] == "errored":
    why_scan_errored = content_scan["reason"]  # not a concern about the files
```